# Postmortem: a transcript download that stopped early, then refused to resume

**Setup.** A shell job at a Claude Enterprise organization downloaded a long Claude Code transcript from the Compliance API endpoint for local sessions (sessions on users' machines). These endpoints are Enterprise-only, with some product coverage in beta. The job authenticated with a Compliance Access Key scoped `read:compliance_user_data`:

```bash
curl --fail-with-body -sS \
  "https://api.anthropic.com/v1/compliance/apps/sessions/local/$SESSION_ID/messages?limit=1000" \
  -H "x-api-key: $ANTHROPIC_COMPLIANCE_ACCESS_KEY" \
  -H "anthropic-version: 2026-10-21"
```

Each response held a `session` envelope (type `compliance_local_session`), a `data` array of `compliance_local_session_message` objects, and `next_page`.

**Failure 1: silent truncation.** The job stopped whenever `data` had fewer than 1,000 items. A page can end early once the response hits its size limit, so a short page proves nothing. The `limit` parameter defaults to 100 and tops out at 1,000, but the only end-of-transcript signal is `next_page` equal to `null`.

**Failure 2: a stale cursor.** Two days later an engineer resumed from a saved `next_page` value and received 400 Bad Request. A walk's cursors expire 24 hours after its first page. The remedy is to start over without `page`, and the new walk reflects the current retention boundary.

**Failure 3: a mismatched cursor.** During the rerun, someone added `order=desc` midway to see recent messages first, since the default order is oldest first. That request also returned 400, this time as an invalid cursor. A cursor is tied to both the session and the sort order under which it was issued.

**Changes made.**
- Loop until `next_page` is `null`, passing each value back as `page`.
- Store cursors together with their session ID, `order`, and first-page time.
- Begin a separate walk to change direction.